An engineer at a company with a huge, decades-old git repository noticed that shell commands run by Claude Code seemed to pause while it worked out which files had changed. She asks whether a newer version helps.

The wait she describes concerns the Bash edit diff, the diff of edits that Bash commands wait for. Claude Code 2.1.333 improved how long Bash commands wait for it in very large git repositories. The release also set a cutoff: after 8 failed tries with no quick success, Claude Code stops trying in that repository for the session. The cutoff is scoped to that repository and that session, so if the diff keeps failing in her repository, the attempts there end after the eighth failure until the session is over.